**A colleague told me that every tool starting with "rdr-" in the Fitch Solutions plugin for Claude follows the "rdr-get-something" pattern. True?**

Not quite. Seven of the eight do, but `rdr-ask-research` does not. The Fitch Solutions plugin's listing in the Claude marketplace names these eight tools with the `rdr-` prefix:

- `rdr-ask-research`
- `rdr-get-financial`
- `rdr-get-krd`
- `rdr-get-peers`
- `rdr-get-ratings`
- `rdr-get-entities`
- `rdr-get-issues`
- `rdr-get-research-list`

Two of them have "research" in the name: `rdr-ask-research` and `rdr-get-research-list`. Note also that `rdr-get-financial` is spelled in the singular. These eight are part of the plugin's 18 listed tools, and the remaining ten begin with `cs-`.